Remove Plugin Installation Setting (`DELETE /v1/organizations/plugins/{plugin_id}/installation_settings/{target}`) in the Plugins API for Claude Enterprise organizations returns 404 when the named target holds no installation setting of its own. A Plugin that already inherits its marketplace's default is one example: it has no `organization` setting, so a request with the `organization` target gets 404. The endpoint also responds with 404 when the Plugin is member-owned, since it removes settings of organization-owned Plugins.